**What the Zoom MCP surface currently does**

The Zoom MCP surface, Zoom's hosted Model Context Protocol server, is currently centered on four capabilities, according to the zoom-mcp skill in the partner-built Zoom plugin for Claude:

- semantic meeting search
- meeting asset retrieval
- recording resource retrieval
- Zoom Docs creation from Markdown

Three of the four concern finding or retrieving meeting material, and one creates content. The skill presents this list as the current shape of the surface.